`waypoints/intervention_metadata.json` is the output file of the initialization step in the clinical-trial-protocol skill, a Claude Code skill in Anthropic's anthropics/healthcare GitHub repository that generates preliminary clinical trial protocols for medical devices or drugs. It is a JSON file of about 1KB. Its contents are the intervention metadata, meaning the details collected about the device or drug under study, and all subsequent steps of the skill use it.